Reprise, the product tour and sales demo plugin on the Claude marketplace, lists four clone debugging tools and three clone snippet tools. The debugging tools share the prefix `clone_debug_`, and the snippet tools share the prefix `clone_snippet_`. Their exact names on the plugin's page are as follows:

```
clone_debug_start
clone_debug_stop
clone_debug_errors
clone_debug_routes

clone_snippet_read
clone_snippet_write
clone_snippet_compare_routes
```